**Q: New to this. What kinds of work do the partner integrations in Claude's plugin for financial advisors actually touch?**

Anthropic calls these integrations partner connectors, and the Claude for Financial Advisors plugin includes eleven of them. Its changelog names five areas they cover: research, fund data, alternatives, planning, and meeting context. The changelog introduces that list with "such as," so those five are examples of the coverage and are not presented as a complete inventory. The same eleven partner connectors are also listed in the Claude connector directory, so you will see them there as well as in the plugin.